**Hold on. If Anthropic keeps scan metadata outside my CMEK key, isn't that just a second copy of my conversations under another name?**

No, it isn't a copy of your conversations. Safety screening metadata is made up of records that Anthropic's automated safety scans produce, for example pattern identifiers and match indicators. These records are derived from the scans, and they aren't conversation content.

You're right about where the metadata sits, though. Anthropic retains it under Anthropic-managed encryption rather than under your customer-managed encryption key (CMEK), which also means that it stays readable after you revoke the key. Preservation of specific records outside your key is a separate matter, and it's limited to three narrow cases: a legal retention requirement, exigent risk of serious harm, and certain terms violations.